**`--model` in the Claude Code CLI**

`--model` is the Claude Code command-line flag that sets the model for the current session. Its value can take two forms. One is a model alias, a short name such as `sonnet`, `opus`, `haiku`, or `fable`. The other is a model's full name:

```bash
claude --model claude-sonnet-5
```

The flag takes precedence over two other places where a model can be chosen: the `model` setting and the `ANTHROPIC_MODEL` environment variable. When either of them names a different model, the value given to `--model` wins for that session.